The bucket exists, the key exists, and every role's trust policy looks right, yet a developer on a brewery-inventory assistant watches **Test setup** in the Claude Console fail at the IAM roles. The cause can sit above the account.

In customer-owned storage for Enterprise Frontier Safeguards (EFS, in beta), Anthropic reaches your Amazon S3 bucket by assuming your IAM roles from its AWS account, `804820989669`. If your AWS organization has a resource control policy (RCP) that denies AWS STS actions to principals outside the organization, AWS refuses those requests no matter what the trust policies say.

The developer should ask the team that manages the organization's policies whether such an RCP exists. If it does, that team adds an exception for `804820989669` to the denying statement, and the developer runs **Test setup** again.